**Using your own organization as a stand-in customer**

During development you might link a user profile to the same Claude organization that owns your OAuth app and bill trial requests to it. Claude Platform OAuth linked billing (beta) allows that link to work only as long as the app's status is **Testing**. Under any other status, an organization that Anthropic has limited to billing customers has to name a customer's profile instead. Otherwise the Claude API refuses the request with HTTP `403` and the code `linked_billing_required`.